**Finding thin control areas before an audit**

Knowing which control areas are well documented and which are thin helps a team judge its audit readiness. One sample report on 156 documents counted them by type, marked Access Control (28) as well covered and Incident Response (8) as possibly needing attention, and flagged missing incident response testing and restoration test evidence. Output of this kind, along with a rename mapping arranged by control area, is what Claude Cowork in the Claude desktop app creates after reviewing a whole audit folder.